Every call to one AWS host fails, or every upload to S3, yet other requests on the same Claude Tag federated connection may go through. CloudTrail has a successful `AssumeRoleWithWebIdentity` event for the role, or nothing new because Claude was reusing earlier credentials. This pattern means that the sign-in worked and that the request stopped before reaching AWS, because Claude Tag's Agent Proxy couldn't sign it with the role's credentials. Claude reports it as HTTP 502 with a reason that starts with `injection failed ("<connection name>")`, sometimes without the name.